**The side panel vanished from my Claude Code cloud session. How do I get it back?**

*I want the card with the added and removed line counts, but all I see is the chat. No panel anywhere.*

The panel that holds the **Changes** card is hidden, and the session's title bar has the control to restore it. Click **Activity panel** or **Show session rail** there.

If neither button is visible, go through the menu instead:

1. Open the **⋯** menu in the title bar.
2. Select **View options**, or **More > View options**.
3. Select **Show session rail**.

With the panel showing again, the **Changes** card lets you open the diff view by clicking its line counts, or create a pull request.